"Forum-Derived Top Questions (Zoom Apps)" is a troubleshooting file inside the Zoom Apps SDK skill of the partner-built Zoom plugin for Claude, which lives in Anthropic's anthropics/knowledge-work-plugins repository on GitHub. Its file name is `forum-top-questions.md`. The file describes itself as a checklist of the most common forum questions for the Zoom Apps SDK. It covers routing questions to ask first, apps that won't load or show a blank panel, a "zoomSdk redeclaration" failure when loading from the CDN, and confusion about authentication.